**How to respond when a tunnel host and an API key are both exposed**

Suppose an intruder may have reached a host that runs a research preview MCP tunnel for your Claude Enterprise organization, and a Tunnels API key was stored on that host. These steps hold when the tunnel's page in claude.ai says "Use connect tokens for this tunnel" or shows a **Beta token**. "Owner" means an Owner or Primary Owner.

1. **Revoke the keys before either case below.** The Owner opens the **Tunnels** page, selects **Manage keys** under **Tunnels API**, and revokes each active key, including those that were never on the host.
2. **Handle the host.** An exposed cluster, host or Owner's account leads to the procedure for responding to a compromised MCP tunnel. That procedure includes the check of each tunnel. This case comes before the key case.
3. **Handle the key.** Treat every tunnel's Beta token as exposed: the Owner rotates it and contacts your Anthropic account team. Expect the tunnel clients that use a rotated token to disconnect.
4. **Deal with tunnels marked "This is a beta tunnel."** They follow the beta tunnel steps, in which the Owner revokes the API keys, removes the custom connectors that point at the tunnel domain, and archives the tunnel, and the account team is notified. Archiving is permanent.
5. **Check each tunnel.** This closes the key case.

**Older releases.** When a tunnel that you have to check is on a release before 3.0.0, ask your Anthropic account team for the check. Leave every certificate unrevoked until then. Requests fail immediately on any install that still uses a revoked certificate authority.